The `max_tokens` limit in a Claude API request includes thinking when the model is Claude Sonnet 5.6, so thinking uses up part of the limit along with the rest of the response. Java and PHP name the parameter `maxTokens`, while C# and Go name it `MaxTokens`. A related change concerns the progress updates that the model gives between tool calls: by default, Claude Sonnet 5.6 returns them empty. Both behaviors can break code that ran with thinking off, and neither raises an API error.